**Briefing: recurrence history in the ncr-writeup skill**

When Claude writes a nonconformance report (NCR) with the ncr-writeup skill from Anthropic's Claude for Manufacturing plugin, it is instructed to look for earlier occurrences of the problem.

**When and what it searches.** The search covers prior NCRs and CAPAs (corrective and preventive action records) on the same part, the same defect, the same process and the same supplier. It runs at the time the NCR is written and does not wait for a request. The skill's reasoning is that "the moment of detection is the only moment anyone is looking."

**The key finding.** The NCR reports whether the earlier corrective action held. The skill calls this "the highest-value single line in Chain 2."

**When the history is thin.** A plant may have no searchable library, and then the NCR says "no searchable history available" instead of omitting the subject. Another plant may have prior NCRs with no CAPA records behind them. Both facts go in the report: `prior_ncrs_found` counts the earlier NCRs, and the line says that it cannot be judged whether a fix held.

**When a prior NCR may be mislabeled.** Before an older NCR counts as history for the same part, its part label is checked. It does not count in any of these cases:

- the `ncrs` tab of the consolidated dataset flags it `ncr_part_differs`;
- that tab flags it `ncr_dated_before_wo`;
- the ERP holds a different part for the work order that the NCR cites.

Such an NCR is still shown. Claude is told to list it as unreliable, give both parts, and say what it would take to settle the question.